**Decision guide: does the Consensus connector fit your work in Claude?**

Consensus is a connector that gives Claude access to peer-reviewed scientific literature. Four checks, each based on its Claude marketplace listing, show whether it matches a task.

**1. Are you in the intended audience?** The listing describes Consensus as built for students, researchers, clinicians, and educators. It adds anyone who wants answers grounded in published research, so a person outside those four roles can still fit.

**2. Does your output need citable sources?** Summaries, literature reviews, and evidence tables can all be grounded in citable sources with Consensus, and each paper has a link on consensus.app. An educator preparing a summary for a class or a researcher drafting a literature review matches this use.

**3. Do you need to restrict which studies count?** Results can be narrowed in four ways:

- If only papers from certain years matter, narrow by publication year.
- If the method matters, narrow by study design, such as randomized controlled trials, meta-analyses, or systematic reviews.
- If the evidence must involve people, narrow to human studies.
- If the question belongs to one discipline, narrow by field of study.

**4. Do the tools match what you plan to do?** Tools are the named operations that a connector offers Claude, and Consensus has eight of them. One is `search`. Four have thread in their names: `create_thread`, `add_to_thread`, `get_thread`, and `find_threads`. The last three are `get_full_text`, `get_references`, and `get_citations`.